Someone renamed a shared environment at Hana's design agency, and the team wants the old label back. Hana, the account administrator, pulls the organization's activity history hoping to copy the earlier wording from it.

The Claude Compliance API can confirm the rename but cannot return the text. In an `environment_updated` activity from `GET /v1/compliance/activities`, the `updates` array marks a renamed environment with an entry of type `name` and an edited description with an entry of type `description`:

```json
[{"type": "name"}, {"type": "description"}]
```

Neither the name nor the description is ever recorded, whether before or after the edit. What Hana does get is the activity's `actor`, its `environment_id` and the optional `created_at`, which point her to who made the edit and when. For the previous wording she has to ask that person or look in her own notes.